**Do I have to download the transparency log keys on every verification run?**

Either approach is allowed. A verifier for the Access Transparency transparency log (beta, Compliance API) can request the key set each time it runs, or it can keep a local copy.

With a local copy, you need a refresh rule. Each checkpoint signature line begins, once base64-decoded, with a 4-byte `key_hash` that selects the key. When you meet a `key_hash` missing from your copy, read the endpoint again:

```bash
curl --fail-with-body -sS \
  "https://api.anthropic.com/v1/compliance/transparency_log/keys" \
  -H "x-api-key: $ANTHROPIC_COMPLIANCE_ACCESS_KEY" \
  -H "anthropic-version: 2026-10-21"
```

Check the keys you receive against Anthropic's published key fingerprints, because a key absent from that list is not legitimate regardless of what the endpoint returns.